**Q: I use Claude Desktop through my company's 3P deployment. A colleague at another firm has the built-in web search connector. Can I switch it on myself? And can I get rid of the GitHub one that IT pushed?**

Neither change is available to you as a user. Built-in servers, the MCP servers bundled inside Claude Desktop on third-party (3P) deployments, work through managed configuration only. One activates only from a `managedMcpServers` entry that an administrator deploys. Users cannot add a built-in server themselves, and they cannot remove one that an administrator has deployed. Getting web search means your administrator deploys an entry for the `websearch` server, and the GitHub server stays as long as they deploy it.